**Q: My app starts Claude Code SDK sessions, and Claude sometimes kicks off background commands. If my host process goes away, does that work keep running?**

As of Claude Code 2.1.333 (November 30, 2026), it ends by default. That release changed SDK sessions so that background commands, monitors and wakeups are ended once two conditions hold: the host is gone, and no subagent is running.

To opt out of this behavior, set an environment variable:

```
CLAUDE_CODE_PRINT_BG_WAIT_CEILING_MS=0
```

The same change added `keep_alive` lines to stream-json output. If you wrote your own parser for that stream, check that it accepts those lines. Run `claude --version` to see whether your installed version includes the change.